**I assumed `review_date` on an attestation activity was the day someone reviewed it. Why is it missing on some records?**

It means something else. On the Compliance API's `org_security_control_attestation_updated` activity, `review_date` is the day on which the security control attestation was due to stop taking effect. The value is an ISO 8601 date and refers to a UTC day, so interpret it in UTC and not in your local time zone. Two situations leave it absent: the attestation had no end date, or the attestation was cleared. The field is optional and nullable, so records from `GET /v1/compliance/activities` without it are expected.